An organization that wants to bill centrally, control spending, view usage analytics or sign members in to Claude through single sign-on (SSO) can do so on Team or Enterprise. Those two plans also let administrators verify domains, restrict org creation, set org instructions, control remote and local connectors, deploy skills across the organization and deploy the Claude desktop app. On Free, Pro, Max and Ultra, every security and administration row of Claude's pricing page reads "No", as does the row for organizational level spend controls.